Google Drive, Microsoft 365, Gusto, and BambooHR are Claude connectors suited to HR work; a connector gives Claude access to a tool the team already uses. Google Drive reaches the handbook, its addenda, and the onboarding template kept in Drive. Microsoft 365 does the same for a policy library in SharePoint or OneDrive. Gusto supplies headcount and people data for reports. BambooHR covers employee records, time off, and reports. Further HR connectors can be browsed as well.